**How to work a Safety Case on Claude Models on Google Cloud (Anthropic managed)**

The Safety Cases API lets you review flagged messages and respond to a case. Five Google Cloud IAM permissions authorize it, and they apply to every workspace in your organization.

**1. Obtain the role.** Among the predefined roles, `roles/claude.admin` is the only one with the compliance permissions. `roles/claude.user` and `roles/claude.viewer` have none of them, including the read-only ones.

**2. Turn on Data Access logs if you want reads recorded.** Google Cloud writes the compliance read routes to Data Access audit logs, and those are off by default. Until they are enabled, the reads in steps 3 and 4 are not captured there.

**3. Find cases and notices.**

```
GET /v1/compliance/review/cases
GET /v1/compliance/review/cases/{id}
GET /v1/compliance/review/notices
```

In order, these need `complianceReviewCases.list`, `complianceReviewCases.get`, and `complianceReviewNotices.list`.

**4. Read the flagged content.**

```
GET /v1/compliance/review/items/{id}
```

This route is authorized by `complianceReviewItems.get`, the permission that gives access to the prompts and responses of flagged messages.

**5. Respond.**

```
POST /v1/compliance/review/cases/{id}/respond
```

The caller needs `complianceReviewCases.update`. Sending a response closes the Safety Case, so complete your reading before making this call.

**6. Look in the right log afterward.** The `respond` call is recorded in Admin Activity audit logs, separately from the reads that led up to it. Reconstructing the whole review means consulting Admin Activity for the response and Data Access for the lookups.